**Packaging hooks inside a plugin**

To define hooks in a Claude Code plugin, events such as PreToolUse, Stop and SessionStart have to sit inside a field named `hooks`, which cannot be left out. A short `description` may be added beside it but is not required.

```json
{
  "description": "Validation hooks for code quality",
  "hooks": {
    "PreToolUse": [...]
  }
}
```

The plugin-dev hook-development skill refers to this layout as the wrapper format, and it belongs in the plugin's `hooks/hooks.json`.